To mirror her agent's work items into a project tracker, Adaeze wrote two mapping functions: one for new items and one for finished ones. The two are nearly identical, and they drift apart with every edit.

One function is enough in the Claude Agent SDK for TypeScript. The hook inputs `TaskCreatedHookInput` (event `"TaskCreated"`) and `TaskCompletedHookInput` (event `"TaskCompleted"`) have matching fields. `task_id` and `task_subject` are required, while `task_description`, `teammate_name` and `team_name` are optional.

```typescript
function toCard(input: TaskCreatedHookInput | TaskCompletedHookInput) {
  return {
    id: input.task_id,
    title: input.task_subject,
    notes: input.task_description ?? "",
    owner: input.teammate_name ?? "unassigned",
    done: input.hook_event_name === "TaskCompleted",
  };
}
```

She leaves `team_name` out on purpose. On both types it carries the session-derived team name, has been deprecated since v2.1.178, and will be removed.